**Q: When Claude for M365 reports a tool call that never finished, what's in the report? Does it include my file's location?**

Neither of the two reports, a usage event and a metric, carries the document's path. Beyond the common fields describing the pane that sends the report, both add:

- the Office app that ran the call
- the tool's name or its fixed label
- whether an extra protection for the scripts Claude runs was on for the pane
- whether the build that found the record started the call (yes, no, or unknown)
- a range for the time from the call's start until the record was found

Only the usage event adds the app's version, the pane's and conversation's IDs, and the exact elapsed time alongside one of six ranges.